**`seen`: the duplicate filter between stream and history (Managed Agents, Python)**

`seen` is the set of event IDs that lets a Claude Managed Agents client read the live stream and the history without handling an event twice. On each connect or reconnect, the beta `sessions.events.stream` call comes first and `sessions.events.list` second, which leaves no gap for an event to fall into. An ID joins `seen` only after its event has a `processed_at` value. The reference loop needs Python 3.11+ and `anthropic` 2.19.0+.

```python
def track(event) -> None:
    if event.id in seen:
        return
    if event.processed_at:
        seen.add(event.id)

async with await sessions.events.stream(session.id) as stream:
    async for event in sessions.events.list(session.id):
        track(event)
```